**Cleaning citations out of user turns without removing too much**

A migration script that deletes every key called `citations` goes further than Claude API version `2026-10-21` requires. The target is narrow: text blocks in `user` messages, whether top-level or inside a `search_result` block, that carry a citations array with entries in it. Those cause a 400 error. The object-valued switch on documents and search results should survive the cleanup, because `"citations": {"enabled": true}` continues to be accepted.